Claude for Foundation Models, the beta Swift package that connects Claude to Apple's Foundation Models framework, leaves out several Claude API features because Apple's provider protocol cannot represent them. The unavailable features include:

* Prompt caching controls
* Stop sequences
* Batch processing
* Files API
* Token counting
* Beta headers

Prompt caching itself still takes place, since the package applies it automatically. Only the settings for it are missing.